**A page threw five native dialogs at my driver and tried two redirects that I blocked. How much of that does Claude get told?**

Claude reads one line covering both refused navigations, with no URL in it. It also reads a line for each of the first three dismissed dialogs, followed by a count of the others, which is two in your case.

That text sits outside the `browser_state` block. Your driver reports these events in `state_changes` as `BetaNavigationRefused` and `BetaDialogDismissed` entries, but they aren't API state changes, so the SDK turns them into text for Claude. This is how the browser toolset works in the Anthropic Python and TypeScript SDKs, where the class is in beta.